To tell the Claude API which RBAC Group to rename, a Claude Enterprise organization puts the group's ID in the URL of the beta Update RBAC Group request rather than in the JSON body. In curl, the ID can come from a shell variable:

```
https://api.anthropic.com/v1/organizations/rbac_groups/$RBAC_GROUP_ID
```

That final segment is a string and is the endpoint's only path parameter, named `rbac_group_id`. Groups provisioned by an identity provider (source type `"scim"`) can't be changed this way.